Any proposed rule (NPRM) that the reg-feed-watcher skill classifies at a tier above "skip" has its comment deadline extracted and shown in the output entry. The Federal Register API returns that deadline as structured data. If comment tracking is enabled in `~/.claude/plugins/config/claude-for-legal/regulatory-legal/CLAUDE.md`, the skill also appends the NPRM to `comment-tracker.yaml` in the same directory, with status "undecided" and the default comment decision owner taken from CLAUDE.md. The skill is part of the regulatory-legal plugin in Anthropic's claude-for-legal repository.